A food-delivery company watches its backend services on an observability platform, but calls to Claude don't show up there. An engineer has begun wrapping every `client.messages.create(...)` call in home-made timing code that reports to the dashboard.

The Anthropic Python SDK supports OpenTelemetry tracing, which covers this need. The SDK emits a span, the trace record of one operation, for each request that it sends. There is a condition: the application has to register an OpenTelemetry tracer provider.

So the engineer's job is to register a tracer provider in the delivery backend. Once it is registered, every request from the SDK yields a span, and those spans can be sent to the company's observability platform.